The instagram-feed-accessibility skill is included in Instagram Posts Skills - Automations.app, a plugin found in the Claude marketplace on claude.com. The listing describes it as a review skill for static Instagram images and carousels. It checks them for visual accessibility, faithful alt text, readable typography, contrast, caption support and mobile cropping.